**Prerequisites for "Build your first MCP server for Claude"**

Anthropic's JavaScript quickstart "Build your first MCP server for Claude" has four requirements:

- **Node.js 18 or later.** The steps were verified with Node.js 22.
- **npm**, which is included with Node.js.
- **Claude Code**, Anthropic's command-line coding tool, installed and signed in. The `claude -p` command needs a signed-in account to send the prompt.
- **Two terminal windows.** One keeps the server running and the other is for commands.

This command shows the installed Node.js version:

```bash
node --version
```